**`"token_lifetime_seconds": 600`**

`"token_lifetime_seconds": 600` on an Anthropic federation rule means that the Anthropic access token returned by the Workload Identity Federation exchange has a lifetime of 600 seconds. The field says nothing about the Microsoft Entra token that the workload presents, which has a lifetime of its own. A short value does not require refresh code in the application, because the Anthropic SDK refreshes the access token automatically.